**I saw the Cyber Verification Program news and told my team it covered every kind of product, constrained or not. Did I get that right?**

No. When Anthropic opened constrained product applications in the Cyber Verification Program (CVP), the unconstrained kind was not open. The Claude changelog entry says so directly: "Applications for unconstrained products aren’t available yet." What opened was the application for constrained products, meaning products built on Claude for defensive security work where customers can't direct the model or see its raw output. Those applications were being accepted for Defense Access, with data retention required. The announcement covered certain types of cyber products, and it gave no date for unconstrained applications.